**My manager wants a risk note before we enable the mode that discards mismatched thinking instead of erroring. What goes in it?**

That mode is `prefix_mismatch_behavior: "drop_block"`, part of the Claude API's beta controls for preserved thinking. Requests keep succeeding after a history edit, at these costs:

- The prompt cache is invalidated from the first dropped block onward.
- Claude can spend extra output tokens working out reasoning it can no longer read, and it may do so on every turn if something changes on every turn.
- Output quality and latency can be affected.

The note should also say that the edit itself stays unfixed, and it should commit to running evals on your own workload before you rely on the setting.